To pick winners of a monthly "power user" award, a biotech lab's script adds up each researcher's tool use, file changes, and artifacts from Claude. The November rankings shift in ways that the developer cannot explain.

The script reads `chat_cowork_unified_metrics` from List User Activity in the Claude Enterprise Analytics API, where counting changed on November 20, 2026 and reached chats gradually. Tool actions and file edits counted in the `sessions` object during the session, so `action_count` and `file_edit_count` could be higher or lower. A session runs from the first successful Bash command, file creation, or file edit by Claude on a UTC day until that day ends.

Skill and plugin use counted in `sessions` even on a day with no session. Artifact counts could move between `chat` and `sessions`, so the script should read artifacts from both objects.